**Q: My understanding is that the initiating-coverage template wants figures numbered in the order a reader meets them, with the attribution in small italics underneath. Have I got that right?**

You have. The placement guidelines in the Equity Research Initiation Report Template, which belongs to the initiating-coverage skill in Anthropic's anthropics/financial-services repository, say figures should be numbered in order of appearance in the report. The source line, meaning the data attribution, should be in a smaller font, italicized, at the very bottom of the figure. Two further guidelines round out the list. Each figure must have its caption directly below the visual, and Figure 1 is typically the stock price chart or the revenue growth trajectory on Page 1.